# Troubleshooting memory stores in Claude Managed Agents

A memory store (beta) holds text documents, called memories, that are addressed by path and outlast a session.

**The agent's write under `/mnt/memory/` fails.** Where stores are mounted into the sandbox, check the target path. Only writes inside a store's own mount directory are persisted. The sandbox mounts `/mnt/memory/` itself read-only, so any other path beneath it rejects the write. A store attached with `access` set to `read_only` also refuses writes.

**You want to add a store to a session already running.** That operation is unsupported, as is detaching one. Memory stores differ from file resources here: they are fixed when the session is created. List the store in `resources` on a new session.

**Another session does not see a recent change.** On a self-hosted sandbox the directory is a local copy, not a live mount. The environment worker syncs it with the store, and a change becomes visible to the store and other sessions only when a sync happens.

**Listing memories returns `400`.** On `GET /v1/memory_stores/{memory_store_id}/memories`, inspect `depth`. Omit it or send `0` for the entire subtree below `path_prefix`, or send `1` for immediate children. Every other value is rejected. Sending both the `managed-agents-2026-04-01` and `agent-memory-2026-07-22` beta headers on a memory store call also yields `400`.

**A listing omits files you expected.** `path_prefix` compares whole path segments and must finish with `/`. A request with `path_prefix=/notes/` includes `/notes/todo.md` and leaves out `/notes-archive/todo.md`, which lives in a different directory.